**Seeing your memory stores on Amazon Bedrock, newest first**

To find out which memory stores exist when working with Claude through Amazon Bedrock, send a `GET` request to the path `/anthropic/v1/memory_stores`. Results come back a page at a time, with newer stores placed ahead of older ones. This operation, which is in beta, is named List Memory Stores (Amazon Bedrock) in the Claude API reference.

```
GET /anthropic/v1/memory_stores
```